Isometric is a certification platform whose scope, according to its Claude marketplace listing, runs across several areas of the industrial economy. The listing names carbon removal, superpollutant reduction, and low-carbon energy, fuels, and materials. Isometric says that it brings all of these areas onto a single platform.